`client.Beta.Organization.TelemetryDestinations.Delete` is the beta method in the Anthropic Go SDK that removes a telemetry destination. It takes a context, the `destinationID` string and an `anthropic.BetaOrganizationTelemetryDestinationDeleteParams` value, sends DELETE /v1/organizations/telemetry_destinations/{destination_id}, and returns `*anthropic.BetaDeletedTelemetryDestination` along with an error. In the call below, `client` is the SDK client and `ctx` is a `context.Context`:

```go
var body anthropic.BetaOrganizationTelemetryDestinationDeleteParams
deleted, err := client.Beta.Organization.TelemetryDestinations.Delete(ctx, destinationID, body)
```